Ravi's scheduling assistant gives Claude on Amazon Bedrock two tools, one that reads the current date and time and one that adds a duration to a date. Their schemas travel with every request and never change, and he would like Claude to stop reprocessing them.

Prompt caching covers tool definitions. He appends a cache point, the entry that tells Claude to cache its work on everything before it, after the tool specs in the Python tools list:

```python
tools = [
  {"toolSpec": add_duration_to_datetime_schema},
  {"toolSpec": get_current_datetime_schema},
  {"cachePoint": {"type": "default"}}
]
```

The cache point comes last so that both `toolSpec` entries fall before it. The first request writes the work to the cache, and follow-up requests within 5 minutes can read it if the definitions are identical. Ravi should check the size too, since content under 1024 tokens before the cache point is not cached.